A person trying to make sense of an unfamiliar workbook can come away with both a written explanation and a marked-up copy for later reference. The explanation draws on the formulas and on whatever documentation the file already holds, for instance a Legend tab and existing cell comments. The markup consists of new cell comments that clarify complex formulas, record assumptions and point out unclear logic. Both come from uploading the spreadsheet to Claude and asking it to explain and annotate the file.